Managed mode and External mode are the Helm chart's names for the two credential modes of MCP tunnels on Claude Platform (research preview). Managed mode is programmatic access, in which the setup component provisions the tunnel token and certificate. It corresponds to `setup.enabled: true` and is the default. External mode is manual provisioning, in which you supply the token and certificate yourself, and it corresponds to `setup.enabled: false`.